OpenAI SDK compatibility requests to Claude can be attributed to an end customer, but only through the `anthropic-user-profile-id` header. The header carries the customer's `uprof_` user profile ID. A `user_profile_id` field placed in the body of a `/v1/chat/completions` request has no effect, because the API ignores it there. Amazon Bedrock reverses the arrangement: the user profile ID goes in the request body on that platform instead of in the header.